# Bad and good drafts in ticket-deflector: a comparison

The ticket-deflector skill in Anthropic's small-business plugin has Claude draft customer replies for a business owner. Its gotchas file sets bad drafts against good ones. Two of its contrasts concern tone and missing data.

## Tone

The bad draft is generic:

> Dear Customer,
>
> Thank you for reaching out. We apologize for any inconvenience and are committed to resolving your issue in a timely manner. Please allow 3–5 business days for processing.
>
> Sincerely, Customer Support

According to the file, the skill is valuable because responses read as the owner's own, and bland text like this gets rewritten from scratch, which wastes effort.

The good approach has Claude read `../../../shared/voice-profile.md` before drafting and write in the owner's actual register. An owner who is short and direct gets a short, direct draft. One who is warm and chatty gets warmth, with their punctuation quirks kept. When the voice file holds no profile yet, Claude is told to follow its "When there is no sample" instruction and ask for three emails the owner was happy with. Should the owner decline or have none handy, Claude is to write plainly and state that the draft is un-voiced, without making up a personality.

## Missing data

In the bad version, the reply is drafted as if all data were available, and a footnote is added at the end: "Note: I couldn't find a PayPal transaction."

In the good version, the notice sits inside the draft, at the exact sentence it affects:

> Hi Sarah, thanks for reaching out. I've looked into your order *[Note: No PayPal transaction found for this email — verify order ID before sending]* and want to get this sorted.

Placed there, the problem reaches the owner's eye before they click send.